Nkechi automates bookkeeping chores for a dental supply distributor. In the web ledger, her agent has to click a row while a keyboard key stays pressed, and she is unsure whether that takes separate key and mouse steps.

One call covers it. In the Claude Messages API browser toolset, the inputs for `left_click` and `right_click` include an optional `modifiers` string, a modifier key chord held for the duration of that action. Examples are "shift", "ctrl+shift" and "cmd+alt". The inputs also take a `target` of type `BrowserClickTarget`, meaning a viewport coordinate or an element reference, and an optional `tab_id`.

```json
{
  "target": { "type": "coordinate", "x": 300, "y": 540 },
  "modifiers": "shift"
}
```

With this `left_click` input, shift is held while the click lands at that point. The same three fields apply when the action is `right_click`.